Content analysis is one of the uses Amira Learning makes of Claude in its AI reading tutor, Amira. As Anthropic's case study describes it, Claude analyzes texts in order to match specific comprehension skills with appropriate passages. The case study offers an example: Claude might select a story with a vivid and rich setting to exercise the skill of explaining the influence of the setting on the plot.